**How to summarize the AI Fluency Index method accurately**

When describing Anthropic's AI Fluency Index, published February 23, 2026, to colleagues, check each of these points before you write.

1. **State the data source and safeguard.** The conversations came from Claude.ai and were studied with Anthropic's privacy-preserving analysis tool. The published analysis includes no personally identifiable information.

2. **Say that the sample was filtered.** The study did not count every chat. A screener retained substantive exchanges with several back-and-forths and dropped greetings, one-word exchanges, test messages, and pure chitchat.

3. **Mention the check on that filter.** Anthropic read 200 of the excluded chats by hand, and that review indicated such chats did not qualify for any fluency indicator. This is why Anthropic was confident the screener left the relative ranking of behaviors unchanged.

4. **Describe the classification correctly.** There were 11 binary classifiers, one per behavioral indicator, each returning present or absent. A single conversation could therefore count toward several indicators, so avoid presenting the indicators as mutually exclusive categories.

5. **Report the weekend effect with its qualifier.** During January 20–26, 2026, some behaviors ran slightly lower on Saturday: iteration and refinement reached 81.4% that day, compared with 87.9% at its weekday high. Anthropic linked this to modest differences between casual and purposeful use and found no day with meaningful structural deviation.